The Contact Center Integration use case of the Zoom plugin for Claude lists four plugin skills as needed. `contact-center` is marked as the primary one. The other three each have a stated role: `zoom-apps-sdk` is for Contact Center apps in the Zoom client, `zoom-rest-api` is for Contact Center API automation, and `zoom-oauth` is for authorization patterns. The plugin is partner-built and lives in anthropics/knowledge-work-plugins.